**Before and after: three type-level fixes in Go code for Claude message batches**

Go's type system catches most misuse of `client.Messages.Batches`, the Go SDK service for the asynchronous Message Batches API. These three pairs show frequent first drafts and their corrections.

**1. The request body has its own type.**

```go
// Before
Params: anthropic.MessageNewParams{Model: "claude-opus-5-6", MaxTokens: 16000}
// After
Params: anthropic.MessageBatchNewParamsRequestParams{
    Model:     "claude-opus-5-6",
    MaxTokens: 16000,
    Messages: []anthropic.MessageParam{
        anthropic.NewUserMessage(anthropic.NewTextBlock("Summarize climate change impacts")),
    },
}
```

The familiar struct for single calls does not fit a batch request's `Params` field. Its batch counterpart has mostly the same fields, so the edit is usually a change of type name.

**2. The batch ID is never the last argument.**

```go
// Before
client.Messages.Batches.Get(ctx, id)
client.Messages.Batches.ResultsStreaming(ctx, id)
// After
client.Messages.Batches.Get(ctx, id, anthropic.MessageBatchGetParams{})
client.Messages.Batches.ResultsStreaming(ctx, id, anthropic.MessageBatchResultsParams{})
```

A params struct comes after the ID in every service method, including when there is nothing to put in it.

**3. Text sits two unwrappings deep.**

A first draft often prints `result.Result` and expects Claude's reply. The reply is reached by calling `AsAny()` at two levels:

```go
if r, ok := result.Result.AsAny().(anthropic.MessageBatchSucceededResult); ok {
    for _, block := range r.Message.Content {
        if text, ok := block.AsAny().(anthropic.TextBlock); ok {
            fmt.Println(result.CustomID, text.Text)
        }
    }
}
```

The outer call reveals which outcome the request had, and only a succeeded result is read for a message. The inner call picks text blocks out of that message's content, and `Text` holds the response. This snippet skips errored, canceled and expired results, which production code should also handle.